**Q: Where does Leadfeeder get the contact details it supplies through its Claude connector, and what legal basis does it give for processing them?**

Leadfeeder states in its Claude marketplace listing that the business contact data comes from its B2B (business-to-business) database, which it says is built from publicly available sources. It treats this as personal data and names a legal basis under the GDPR: Leadfeeder's legitimate interests, citing Art. 6(1)(f) GDPR. The interests it identifies are providing and marketing its services to its users and clients. Both points, the origin of the data and the legal basis, are Leadfeeder's own statements about its processing.